The technical lead of an internal automation team plans one agent that draws on many connected systems. Before writing the configuration, he wants to know how many capabilities a single agent can be given.

The `anthropic_beta_agent` resource of the Anthropic Terraform provider (public beta) uses the optional `tools` argument for the tool configurations available to a Claude Managed Agents agent. It is a list, and the documentation's example has one entry:

```terraform
tools = [{ agent_toolset_20260401 = {} }]
```

The limit is 256 tools across all toolsets. The count covers the tools in every toolset combined, so spreading them over more list entries does not raise the ceiling. He should add up the tools in all the toolsets he intends to attach, including any `mcp_toolset` that references an MCP server, and keep the total at 256 or fewer.